Cepheid, a Danaher company, is using Claude to accelerate how its assay development team drafts and refines regulatory documentation for diagnostics in development. This account comes from a testimonial on Anthropic's Claude for Life Science Teams page, which says the work benefits more patients by moving faster than a traditional release cycle. The testimonial adds that partnerships like the one with Anthropic help Danaher and its operating companies accelerate ideas to impact.